Autosheet, the plugin that lets Claude run a spreadsheet agent in Google Sheets, handles a set of jobs that its Claude marketplace listing calls "Everyday tasks". It creates, fixes and explains formulas. It builds charts, pivot tables, analyses, reports and dashboards. It also applies formatting and styling, whether to individual cells, to ranges or to entire sheets.